For their tenth anniversary, an accountant wants to hand his husband a trip plan that looks like a gift, yet he has no design skills and expects a plain document with standard headings. The wording of his prompt to Claude changes the result. Phrasing such as "Design this like something a high-end travel agency" or "Make this look like a magazine itinerary" prompts Claude to use sophisticated typography, professional color systems and a polished layout instead of default formatting. He adds one of those phrases to his itinerary request, after the destination, dates and interests. He can go further by asking for elegant typography and organized text that feels expensive, with every design choice serving both aesthetics and utility.